**Diagnosing `Claude Code process exited with code N`**

This error from a launching program reports an exit code, not the cause, so diagnosis means finding the underlying message. In VS Code, follow the **Show logs** link shown with the error (labeled **View output logs** before extension v2.1.334). In an Agent SDK application, catch the error around the message loop. From a terminal in the same project, two commands help:

```bash
claude
claude doctor
```

The first usually reproduces the failure with its real error message, and the second checks the installation and configuration.